**Q: When Claude reviews an offer with the hiring-review skill, which local rules does it look into besides non-competes?**

Step 4 of the hiring-review skill, part of Anthropic's employment-legal plugin in the GitHub repository anthropics/claude-for-legal, deals with jurisdiction-specific requirements. It tells Claude to check the jurisdiction table in the plugin's configuration file, `~/.claude/plugins/config/claude-for-legal/employment-legal/CLAUDE.md`, for the place where the hire will work. Claude is then told to research four common categories for each hire: pay transparency, ban-the-box rules on criminal-history inquiries, salary-history limits, and any offer-letter or onboarding notices that the jurisdiction requires. For all four, the instruction is to cite primary sources and verify that they are current. The skill has these rules researched at review time and does not store them.